An internal communications coordinator wants developers to see short company notices when they begin coding with Claude. She gave IT five notices, but a colleague using the desktop app saw only one, and only once that day.

That matches how the Claude Code setting `companyAnnouncements` works in a local session of Claude Desktop's Code tab. With Claude Desktop v5.1231.0 or later, a user sees a single announcement, picked at random, the first time they open the Code tab after starting the app. The announcements come from the managed source that applies on that user's computer, so IT needs to set the key in that source. Because the pick is random, she can't count on a particular notice out of the five being the one shown. The key also still applies in the terminal.